Should a broad "help with anything" assistant built on Claude Managed Agents be given web tools just in case? It should not: general-purpose and open-ended jobs keep them off, and the user is told how to turn them on. An agent whose stated task is to read public web pages is a different case, because its described job needs the web. For that agent, set `enabled` to true on `web_fetch` or `web_search`. In the Go SDK the per-tool entry for fetching looks like this:

```go
{OfWebFetch: &anthropic.BetaManagedAgentsWebFetchToolConfigParams{Enabled: anthropic.Bool(true)}},
```